Otter set privacy and security requirements for adopting Claude in its AI Meeting Assistant, and one of them was zero data retention with Anthropic. Richard Tasker, Director of Product Management at Otter, said in Anthropic's case study that Anthropic agreed to the requirement and that this "was key for us." He also described the Anthropic team as really accommodating in working with Otter.